A skincare brand sells to shoppers and also supplies a few dozen salons. Shoppers send messages through social and messaging apps, while the salon accounts talk to the brand in a workplace chat tool. The support coordinator wants automated help in both places.

Chatbase, a customer support platform that uses Claude, deploys AI agents across multiple communication channels so that companies meet customers where they are. For B2C (business-to-consumer) use, it spans channels like Instagram, Messenger and WhatsApp. For B2B (business-to-business) customers, it offers Slack integration. The coordinator's two audiences match that split: shoppers would reach an agent on Instagram, Messenger or WhatsApp, and salon accounts that use Slack are served by the Slack integration.